**I'm thinking about building a dreaming system myself and came across the Code with Claude talk on Hex's dreaming infrastructure. I assumed it would be a polished success story that skips whatever went wrong. Is that right?**

No, not according to how the session is described. The description of that Code with Claude session calls it "Extremely practical for building dreaming systems, including missteps." In other words, it is billed as a practical session on the kind of system you have in mind, and the missteps are part of the stated coverage. For background, the description says Hex's dreaming infrastructure transforms end-user agent interactions into trusted, governed data context validated by the data team. The "extremely practical" label is the session description's own claim.